Lena, a senior frontend developer, is drafting a review command for her team's Claude Code plugin and cannot decide which concerns to hand to an agent and which to a skill.

One worked division appears in `complete-review.md`, an example in the command-development skill of the plugin-dev plugin (anthropics/claude-plugins-official). In Phase 2, the code-quality-reviewer agent examines structure, error handling, tests and documentation. In Phase 3, the coding-standards skill validates naming, formatting, best practices and framework patterns:

```markdown
**Phase 2: Deep Review (Agent)**
Launch the code-quality-reviewer agent for detailed analysis.
Agent will examine:
- Code structure and organization
- Error handling patterns
- Testing coverage
- Documentation quality

**Phase 3: Standards Check (Skill)**
Use the coding-standards skill to validate:
- Naming conventions
- Code formatting
- Best practices adherence
- Framework-specific patterns
```

Lena can start from these two lists and substitute the names of her plugin's own agent and skill.